`List<ContentBlockParam>` is the type that `Content` takes on a `UserMessageParam` in the Anthropic C# SDK when a message to Claude holds several content blocks, such as images, documents, text or search results. The list has to be constructed explicitly with `new List<ContentBlockParam> { ... }`. A bare collection expression, `Content = [...]`, is rejected by the compiler with error CS9174.

```csharp
new UserMessageParam
{
    Content = new List<ContentBlockParam>
    {
        new ImageBlockParam { Source = new UrlImageSource { Url = "https://example.com/chart.jpg" } },
        new TextBlockParam { Text = "What is in this image?" },
    },
}
```